**MCP governance and guideline proposals need no conformance scenario**

Someone proposing a change to Model Context Protocol (MCP) governance, workflow or community structure does not have to supply conformance tests, and the same is true for an author writing up non-normative guidelines or best practices. The first kind of proposal is a Process SEP and the second is an Informational SEP. Both types fall outside the conformance test requirement that SEP-2484, created on 2026-03-27, established for Standards Track proposals.